**In Claude Code I set both a day of the month and a weekday in my cron expression, expecting it to need both. It fires far more often. Also, is Sunday 0 or 7?**

Either number works: in expressions for `CronCreate`, the tool that schedules session-scoped tasks, Sunday is `0` or `7`, and the count runs through `6` for Saturday.

The extra runs come from standard vixie-cron semantics. When you constrain both day-of-month and day-of-week, a date qualifies if either field matches. Take this expression:

```text
0 9 15 * 1
```

It matches 9am on the 15th of each month and also 9am every Monday, not only Mondays that land on the 15th.